A product designer hears that her Claude Enterprise admin is making all new chats begin on one model, and worries that she'll lose the ability to switch for difficult work.

She keeps it. With Always start with the default model and effort level turned on, she can change both model and effort inside a conversation, and only her next conversation returns to the default. If the default changes, for example by moving to a newer version of the chosen model, her next conversation starts on the new one. The setting covers chat, Cowork, Claude Code, Claude for Office, Claude Design and Claude Science.

There is one exception. Members who have Auto through the model router (beta) start new web and desktop chats in the unified Claude experience on Auto, even after switching models in their last chat.